A mobile developer named Tomás remembers a small follow-up fix the day after his pull request was merged. He comments on that old thread asking Claude to make the change, and is surprised to find the commit on a branch he has never seen.

Claude Code Action, the GitHub action that runs Claude on pull requests and issues, chooses a branch according to context:

- **Open PRs**: Claude pushes directly to the existing PR branch.
- **Closed or merged PRs**: Claude creates a new branch, because it cannot push to closed PR branches.
- **Issues**: Claude always creates a new branch with a timestamp.

Tomás's pull request was already merged, so the second rule applied and the new branch is expected. Had he made the request while the pull request was still open, the commit would have landed on its existing branch.